**Q: I'm writing a switch statement over API key types for the Claude API's beta organization API. What values do I have to cover?**

The type of an API key is defined by `BetaAPIKeyType`, which takes one of four string values:

```
BetaAPIKeyType = "legacy_admin" or "legacy_workspace" or "service_account" or "user"
```

Your switch therefore needs cases for `"legacy_admin"`, `"legacy_workspace"`, `"service_account"` and `"user"`. Don't confuse this with the `type` field of `BetaAPIKeyCreatedBy`, which describes the actor that created the object. That field allows only `"service_account"` or `"user"`, while the two values beginning with `legacy_` belong to `BetaAPIKeyType`.